How fast you may call, how much you may spend, and which end customer is behind the activity are three separate questions on Claude Models on Google Cloud (Anthropic managed). Attribution to end customers is handled by user profiles. Spending is covered by organization and workspace spend limits in the Claude Console. To look up rate limits programmatically, send a request to the base URL without the workspace, using the Rate Limits API, which is available for reading limits.